Getting back generated files that an earlier chat export missed depends on whether you saved the IDs that failed. With saved IDs, which start with `claude_file_`, simply send them again. Without them, run a new export of the chats and fetch the absent files. Integrations that pass such IDs to the file endpoints can stay as they are. These steps repair the effects of the Compliance API bug, present until December 11, 2026, that returned 400 `Invalid claude_gen_file_id format`.